Two rows share a project ID, but one shows an old value and the other a new one. This is how the Usage and Cost Analytics API on Claude Platform (beta header `analytics-usage-cost-2026-08-24`) reports a project when both values have usage or cost in the range: one row per value. The cause is an edit to the project's tag value during that range, which can be a first setting, a change, or a removal.